**Q: Does every agent I define with `claude --agents` need system prompt text? I thought leaving `prompt` blank wasn't allowed.**

An empty `prompt` is allowed on Claude Code v2.1.281 or later. In an `--agents` JSON definition, `prompt` is the agent's system prompt, the counterpart of the Markdown body in a file-based subagent.

One case is worth knowing. The separate `--agent` flag selects an agent as the session's agent. If you select an agent whose `prompt` is empty and whose definition has no `memory` field, the session's system prompt is left unchanged. That outcome is tied to both conditions together: the empty `prompt` and the absence of `memory`.